Zoom AI Companion is described in the AI Companion Integration guide of the Zoom plugin for Claude (partner-built, in Anthropic's `knowledge-work-plugins` repository) as a provider of AI-powered features. The guide's overview lists five of them: meeting summaries that are generated automatically, meeting transcripts, real-time transcription, smart recording highlights, and conversation archives.